The cost of failure on the Claude API has three parts when a cheaper Claude model does not complete its task. First, the tokens of the failed attempt are billed anyway. Second, the retry is billed on top of them. Third, the project absorbs whatever the failure costs downstream. A low per-token price does not cancel any of these, which is why every judgment about reducing Claude API spend weighs cost and quality together.